**Dropping `team` while keeping the other labels**

A claude.ai project no longer needs its `team` label. Check first whether that tag key or its value is archived, because in that case removal can't be undone by setting the tag again. Expect, too, that Claude Enterprise reports will permanently leave usage from the unlabeled period untagged for that key. Removal in the beta Admin API is an update with a `null` value, shown here in the Python SDK, and the reply contains whichever project tags are left.

```python
import anthropic

client = anthropic.Anthropic()

remaining = client.beta.organization.apps.projects.tags.update(
    "claude_proj_01KGp4eZNug9ri4kE35RSppq",
    tags={"team": None},
)
print(remaining.tags)
```